A firmware engineer named Tomasz builds on a shared Linux server and opens Code sessions there over SSH from Claude Desktop on 3P. His company connects to Vertex AI with a service-account file, and the `inferenceVertexCredentialsFile` key (the full path to that JSON file, available since version 1.2581.0) is set. He wants to know where the remote session looks for the file.

With the key set, Code sessions over SSH to a Linux or macOS host use the file at the same place under the user's home folder on that host. If the local file sits at `keys/vertex.json` inside his home folder, Tomasz puts a copy at `keys/vertex.json` under his home folder on the server. One exception applies: when the file is not inside the home folder on the local computer, those SSH sessions need a launcher.